The `memory_store` entry in a dream's `outputs` array references a fully populated store once the dream's `status` is `completed`. Dreams are a research-preview Claude Managed Agents feature that reorganizes an input memory store into a new one. The result is an ordinary memory store in the workspace, open to review through the Memory Stores API or the Claude Console. After review, it can be attached to future sessions as a `memory_store` resource, replacing the input store or sitting alongside it. An unwanted result is discarded by deleting or archiving the store.